The nightly job at a restaurant reservation platform logs "nothing new from Anthropic" whenever the first response has an empty list, and then exits. Days later the team discovers cases it never saw.

An empty list doesn't prove that the results are finished. In the Safety Cases API, a beta feature of the Compliance API, a list response has two fields: `data`, which holds the Safety Cases, and `next_page`, which points to the following page. A page can be short or even empty while `next_page` is still set. The job has to send the `next_page` value as the `page` parameter, and repeat that until the response looks like this at the end:

```json
"next_page": null
```

Only a `null` value marks the last page. In the Python SDK, iterating over the result of `client.beta.compliance.review.cases.list()` fetches the extra pages automatically.